**I assume the job-post-builder skill cares about my interview rounds because the questions differ from round to round. Is that the reason?**

Yes. In Anthropic's Small Business plugin, the job-post-builder skill treats the interview process as a critical intake field because the interview guide is organized by stage, and each stage gets its own question set. Claude asks four things:

- How many rounds or stages are there?
- Who conducts each one: recruiter, hiring manager, peer, skip-level or panel?
- What is each meant to assess, such as culture fit, technical depth or cross-functional collaboration?
- Does any stage include a take-home exercise or work sample?

Your answers are collected in Phase 1, ahead of any research or writing.